**Narrowing the list to a single agent**

Before changing one of his agents, Tomás, a backend engineer at an online bookshop, needs to know which jobs depend on it. His current script downloads every job the company has and loops through them, discarding those that belong to other agents.

The Claude API can do that filtering for him. The List Deployments endpoint of the Managed Agents beta, `GET /v1/deployments`, accepts an optional string query parameter named `agent_id`. When it is set, only the deployments of that agent are returned:

```bash
curl "https://api.anthropic.com/v1/deployments?agent_id=agent_011CZkYpogX7uDKUyvBTophP" \
    -H 'anthropic-version: 2026-10-21' \
    -H 'anthropic-beta: managed-agents-2026-04-01' \
    -H "Authorization: Bearer $ANTHROPIC_API_KEY"
```

Tomás deletes his loop. Archived deployments of the agent stay out of the result unless he also sets `include_archived` to true.